A toy company already tags unreleased designs with a label in Microsoft Purview. Hana, an Owner of its Claude organization, has been telling staff which tagged files to keep out of their chats, and she'd like the rule applied automatically.

On Claude Enterprise plans, the Microsoft 365 connector supports blocking by sensitivity label. An Owner or Primary Owner connects a Microsoft Entra tenant and chooses the Microsoft Purview sensitivity labels to block. The connector then checks SharePoint and OneDrive files, email, and email attachments before it gives Claude the content.

The block follows the tenant. It applies to everyone who connects with a work or school account from the tenant Hana connected. It doesn't apply to people who connect from another tenant or with a personal account. Some content is never checked, including Teams messages, calendar events, and file types other than Office, PDF, and MP4.